"Is the job done?" and "did this request work?" need two separate checks when PHP code runs a Claude API message batch. A batch that has ended can still hold entries that errored, were canceled or expired. In the Claude PHP SDK, the per-request answer sits on each entry from `resultsStream()` as `$entry->result->type`. The job-level answer sits on the batch returned by `retrieve()`, in `processingStatus`, where `'ended'` is the value to wait for.

```php
$done = $client->messages->batches->retrieve($batch->id)->processingStatus === 'ended';

// Inside the results loop, once $done is true:
$worked = $entry->result->type === 'succeeded';
```